**Q: In the cookbook's embedding-based tool lookup, Anthropic's servers do the searching, right? I figured I'd upload my tools and the API would pick.**

Not in that recipe. The tool search in the Claude Cookbook recipe "Tool search with embeddings" is implemented client-side, meaning your own Python application holds the tool library and runs the search. It uses semantic embeddings, vectors that capture the meaning of text, to discover relevant tools dynamically based on task context. The recipe keeps its tools in a Python list and loads the embedding model in the notebook with the sentence-transformers package:

```python
from sentence_transformers import SentenceTransformer

embedding_model = SentenceTransformer("sentence-transformers/all-MiniLM-L6-v2")
```

Claude itself receives a single `tool_search` tool that returns matching capabilities on demand.